Claude Security, Anthropic's product for scanning codebases for vulnerabilities and generating targeted patches, was previously known as Claude Code Security. Ahead of its public beta it went through a limited research preview, in which hundreds of organizations of all sizes tested it. Anthropic said that feedback from those organizations shaped the public beta release.